**Linked accounts in the Verification Portal**

Linked accounts (portal.anthropic.com/linked-accounts) is the Verification Portal page for connecting a cloud provider account when applying to Anthropic's Cyber Verification Program (CVP). The steps are:

1. Select "Link account" and choose the provider.
2. Enter the account details and complete the setup step for that provider, which differs for AWS, Google Cloud, and Azure.
3. Select "I've granted access," then "Verify."
4. Choose "Cyber Verification Program" and click "Apply" from the Programs page.